**Weak Controls and Strong Controls for AI Agents: A Comparison**

Anthropic's "Zero Trust for AI Agents" guide repeatedly sets a control that falls short against one that holds. Four such pairs follow.

| Area | Falls short | Recommended |
|---|---|---|
| Integrity | Signatures verified only at deployment | Signing at every stage, plus runtime verification |
| Identity | Several agents sharing credentials | A unique ID and separate credentials per agent |
| Actions | Implicit or vague permission | Written lists enforced through permissions |
| Containment | Friction for the attacker | Further restriction of what the agent can do |

On integrity, the guide asks teams to sign models and software cryptographically at every stage through production deployment. Checking only at deployment might not catch later tampering.

Identity requires that every agent instance carry a unique, cryptographically rooted identifier persisting across its actions. Investigators can then filter audit logs by agent, reconstruct action sequences and attribute outcomes to specific instances. Splitting work among multiple agents that all hold the same credentials fails to compartmentalize the risk.

For actions, an agent allowed to read customer records, summarize information and draft responses has clear boundaries, while one allowed to "help with customer service" does not. Enforcement must be granular, since an instruction such as "Don't do this" is not the same as a permission that blocks the action.

Containment is judged once approved actions, prohibited actions, escalation triggers and scope limits exist. The team identifies the effective blast radius, meaning what could go wrong after a compromise, and applies the "impossible vs. tedious" test. A plan that counts on the attacker needing many requests or getting past several rate limits should be assumed to fail, and unacceptable risk calls for adjusting the earlier settings.